**Setting a calendar reminder that is frequent enough**

The sole developer of a used-textbook exchange maintains a custom log verifier and looks at its trusted keys once a quarter. She worries that a signer change could land between reviews.

It could, because the promised minimum notice is shorter than a quarter. For the beta Access Transparency transparency log, Anthropic announces a planned new signing key in its published key fingerprints table at least 30 days before that key signs its first checkpoint, the signed commitment to the log's entries. In a planned rotation, the `log_keys` array from `GET /v1/compliance/transparency_log/keys` also lists the key during that time.

She should look at the table more often than every 30 days. When it announces a replacement key, she adds the new fingerprint and its switch date (the day signing changes over) to her verifier before that date arrives.